A week after switching to Kata, the team behind a 3D-printing quote tool lists its sandbox pods and still sees `runc`, the standard container runtime, beside some of them. They had assumed that the switch covered everything.

This is expected in self-hosted Claude Managed Agents on Kubernetes. Moving to gVisor or Kata, the sandboxed runtimes, leaves earlier sessions running under `runc`, where agents' commands share the node's kernel and a kernel flaw can give an agent control of the node and its pods. The way to end those sessions is to archive them, and the order of steps matters. Archiving a session deletes its `/workspace` volume, so the team first copies out any files it needs, such as the generated quotes, and only then archives the old sessions.